The serious adverse event (SAE) definition from 21 CFR 312.32(a), used as example text in the NIH/FDA clinical protocol template of Anthropic's clinical-trial-protocol skill, extends to "important medical events". Such events may not result in death, be life-threatening or require hospitalization, yet they may be considered serious. The condition is that, based upon appropriate medical judgment, they may jeopardize the participant and may require medical or surgical intervention to prevent one of the serious outcomes listed in the definition.